`sshTransport`, when unset or `auto`, lets Claude Desktop on Windows choose its built-in SSH client over the OpenSSH client in certain cases. One is a host whose identity file in the app is a PuTTY `.ppk` file that the built-in client can read, for example a version 2 RSA key with no passphrase. Another is a host that asks for a password or one-time code while a user waits, when Windows won't let the app start its sign-in helper.